**Q: The app I'm automating with Claude's computer use tool has a login screen. Which tool parameter takes the credentials?**

They belong in the prompt. When the model needs to log in during a computer use task (Claude driving a desktop by screenshot, mouse and keyboard), give it the username and password inside XML tags such as `<robot_credentials>`:

```text
<robot_credentials>
Username: example-user
Password: example-password
</robot_credentials>
```

Weigh the risk first. Running computer use inside applications that require a login raises the chance of bad outcomes caused by prompt injection. Anthropic's guide "Mitigate jailbreaks and prompt injections" is worth reviewing before you hand login credentials to the model.